An entire Google Cloud project can end up with zero data retention (ZDR) as a side effect of one admin action: accepting the terms for offering ZDR to your customers. The project in question is a linked one, and Anthropic's "Keep ZDR off a Google Cloud project" guidance addresses the case. This project-wide effect belongs to Claude Models on Google Cloud (Google managed), whereas the Anthropic managed variant applies ZDR to a workspace.